**We aren't collecting anything new, only calculating a behavioral score for each user from what we have. Would Anthropic's privacy triage skill even care about that?**

It would. The use-case-triage skill in the privacy-legal plugin, found in Anthropic's claude-for-legal repository, says that inferred data and derived attributes count. When an activity generates inferred data about individuals, Claude is told to treat the inferred attribute as personal data for triage purposes, triage being the check on whether a Privacy Impact Assessment is needed. The skill's two examples are a behavioral score and a predicted preference, so your case is named directly. It also carries a warning: "Don't let 'we're just computing a score' obscure what the score represents."